Position in the result list says nothing reliable about which request an answer belongs to, because Claude's batch processing does not guarantee order. Matching depends on a label that the developer attaches to each request. A label such as `review-8841` that points to a known record makes the lookup simple, and each label may be used by only one request in the batch. In the Message Batches API this label is the `custom_id`.